The exit condition for the Scale stage, as Anthropic's Founder's Playbook defines it, is a threshold event rather than a single milestone: the company is sustainable even as the founder is, increasingly, not directly running day-to-day operations. By that point the startup has demonstrated systematic growth and built organizational governance and compliance infrastructure that satisfies the most demanding external reviewers. It also has a solid answer to the question, "If a well-funded incumbent copied your product today, would your users stay?"